**Session URL attribution and Ctrl+G in Claude Code 2.1.9**

Session URL attribution was added in Claude Code 2.1.9 on January 16, 2026, and it applied to commits and pull requests (PRs) created from web sessions. Ctrl+G, the external editor shortcut, was extended in the same release: it began to work in the "Other" input field of AskUserQuestion.